**For Claude Fable 5, I should read the Fable 5.2 "What's New" page, correct?**

*I figured the newest page would be the one to use for the whole family.*

Use a different page for that version. Claude Fable 5 is covered on "Introducing Claude Fable 5", which also documents Claude Mythos 5:

```
https://platform.claude.com/docs/en/about-claude/models/introducing-claude-fable-5.md
```

There you'll find capabilities, API changes and availability stages for those two models. The page you had in mind, "What's New in Claude Fable 5.2", is the one for Claude Fable 5.2 and Claude Mythos 5.2. Match the page to the version number of the model you're working with.